**`claude-lock.json` in sentry-autofix**

`claude-lock.json` is the lockfile in which `ant apply` records the IDs of what it creates or updates, and the sentry-autofix app reads it. The quickstart, a Claude Managed Agents example in anthropics/claude-quickstarts, ignores the file because those IDs belong to your own organization. Its README gives different advice for your own project: commit the lockfile so teammates and CI update the same resources.